**Once Drive is switched on in a chat, what can I ask Claude to look up? Can it tell me who has access to a doc?**

Yes, it can. With the Google Drive connector turned on in a Claude conversation, Claude is able to:

- search your Drive
- list your recent files
- check a file's details and who it's shared with
- read a file's content

That covers questions like "What files have I worked on in the last week?" or a request to read a budget spreadsheet and say which lines are over plan. One caution applies to size: for a very large file of any type, the content Claude receives can be incomplete, so an answer about such a file may miss parts of it.